A sentence-length cap in a prompt is a style rule, and Claude Fable 5.2 follows style rules closely. If the cap is a hard limit, the model's prose can come out choppy as a result. This shows up without any change to code, so prompts and harnesses designed for earlier models deserve a look for strict writing constraints of this kind before they are used with Claude Fable 5.2.